A developer who sees that a chat was created but finds none of its wording is looking at the Activity Feed, the event log of Anthropic's Compliance API. Getting message bodies or the contents of an uploaded file takes different calls, made with a Compliance Access Key that has `read:compliance_user_data`, and it works for Claude Enterprise content only. Those calls go to the Compliance API's chat, message, and file endpoints.